**Top-level effort value: what editing it costs**

The top-level effort value is the `output_config.effort` setting on a Claude API request itself. Giving it a different level between requests of one conversation can invalidate part of the prompt cache or all of it. The preferred alternative is per-message effort (beta, select models), where a `system` message carries the new level. Nothing ahead of that message is altered, which means the cached prefix continues to match.